**`created_at[gte]` and `created_at[lte]` on List Memory Stores**

`created_at[gte]` and `created_at[lte]` are optional query parameters of the Claude API's beta List Memory Stores endpoint, `GET /v1/memory_stores`. Each takes a string in date-time format. With `created_at[gte]`, the results hold only memory stores created at or after the given time. With `created_at[lte]`, they hold only stores created at or before it. Both limits are inclusive, so a store created exactly at the given time is returned.

```bash
curl -G https://api.anthropic.com/v1/memory_stores \
    --data-urlencode 'created_at[gte]=2026-03-15T10:00:00Z' \
    -H 'anthropic-version: 2026-10-21' \
    -H 'anthropic-beta: agent-memory-2026-07-22' \
    -H "Authorization: Bearer $ANTHROPIC_API_KEY"
```